An organization's Inference hook, the Claude Enterprise mechanism that asks its AI security server for an allow or deny verdict, spans all of its Claude products. Examples include Claude in Chrome, Claude Tag, Claude for Microsoft 365, Claude Code, Cowork and claude.ai, and the list isn't exhaustive. Web, desktop apps, mobile apps, the CLI and Slack are all governed. File checks, the beta feature that examines uploaded files, are narrower: some uploads aren't covered, and neither are some routes by which content reaches Claude.